**The "Policy" and "Requests" tabs in Plugins & skills**

The "Policy" and "Requests" tabs in Claude's Organization settings > Plugins & skills govern plugins that users build themselves on Team and Enterprise plans. Settings on the "Policy" tab control sharing and publishing: a user can share a plugin with specific colleagues or groups, or submit it to be published to the organization's library. The "Requests" tab is where those plugin submissions get reviewed. Both paths exist alongside marketplaces, which are how owners distribute plugins to the organization.